**claude.ai and the web Console for experimenting with Claude**

claude.ai was one of two ways to experiment with Claude, and Anthropic's web Console was the other, according to a reference answer in the evaluation of the Claude Cookbook guide on Retrieval Augmented Generation (RAG), published July 2, 2024. A generated answer that mentioned claude.ai but offered the Quickstart guide and an API call as the second method did not match this reference and was marked incorrect.